**Tier 2 of progressive disclosure: the instructions**

The instructions tier is the second of three in progressive disclosure, the loading strategy used by agents that support Agent Skills. It consists of the full body of a skill's `SKILL.md` file. That body is loaded when the skill is activated, which happens when the model decides the skill is relevant. The recommended size for these instructions is under 5000 tokens.